To save memory, a museum archivist's developer shrinks each scanned manuscript page, sends it to Claude and discards the big file. When Claude asks for a closer look at a margin note, only the reduced copy is left to enlarge.

The Claude Cookbook's Python zoom tool keeps both versions in play. Its `handle_zoom(original, view_size, x1, y1, x2, y2)` takes the full-resolution `original`, so the crop uses every pixel of the scan. It also takes `view_size`, the size of the copy Claude saw. That copy is the output of `prepare_image()`, the helper that resizes an image to exactly the size Claude will see, and its size is the coordinate space of `x1`, `y1`, `x2` and `y2`.

```python
view = prepare_image(original)  # this copy is uploaded to Claude
result = handle_zoom(original, view.size, x1=0, y1=0,
                     x2=view.width, y2=int(view.height * 0.3))
```

`result` is a list of text and image blocks, sent back to Claude as the tool result content.